Calling `client.beta.agents.create()` with an `inference_geo` of `"us"` in the `model` object yields an agent pinned to US inference. The Python SDK code for Claude Managed Agents (beta) is:

```python
agent = client.beta.agents.create(
    name="Geo-pinned assistant",
    model={"id": "claude-opus-5-6", "inference_geo": "us"},
    system="You are a helpful assistant.",
)
```

The `model` object in the response carries the pin, which Python code reads as `agent.model.inference_geo`. Updating the agent's `model` object later changes or clears the pin.